Resuming an unfinished Claude turn on a message thread (beta server-stored conversation, header `message-threads-2026-08-12`) requires no new content. Send a continue request that points at the `id` of the response that paused and has `"messages": []` in its body. A fresh `user` message must not be sent at this point. Threads are best-effort, so the resume can fail with a 404; the recovery is a new create request carrying your own copy of the conversation, and that copy has to contain the response that paused. This procedure applies to `pause_turn`.